A grant-writing assistant for nonprofits runs on Claude Platform on AWS. Its developer is adding a background job that registers each new nonprofit, plus a status column showing whether a nonprofit has been restricted.

User profiles cover the registration: one profile per end customer, with an ID that attributes requests to it. On Claude Platform on AWS, the job creates them in the company's organization on that platform. It calls the platform's base URL and uses the platform's own authentication. The principal that runs the job must have been granted the user profile IAM actions, so that permission belongs in the job's setup.

The status column deserves caution. On Claude Platform on AWS, a user profile's enforcement fields don't always report restrictions and bans. An empty value there doesn't prove that the nonprofit is in good standing, and the column's wording should avoid implying so.